**Q: I launch Claude Code with `--model sonnet`, which I thought always means the newest Sonnet. Why does Code Mode say it only works with Sonnet 5.5 and later?**

The `sonnet` alias doesn't always point to the newest model. On some providers, aliases like that select older models, which can produce the reason `it only works with Opus 5.5, Sonnet 5.5 and later models`.

Skip the alias and pass the full name of a supported model that your account can use:

```bash
claude --model claude-opus-5-5
```

On Microsoft Foundry, pass the name of your deployment of a supported model instead. Make the change in a new session. Code Mode is the experimental Claude Code feature where Claude writes JavaScript to make tool calls.